**context7 and Playwright in claude-automation-recommender**

Among the MCP servers, meaning external tool integrations, that the `claude-automation-recommender` skill suggests are context7 and Playwright. The skill, part of Anthropic's claude-code-setup plugin, recommends **context7** for live documentation lookup when a project uses popular libraries such as React or Express. It recommends **Playwright** for browser automation and testing when the codebase has a frontend with UI testing needs.